Before approving a new add-on for her team, an engineering manager likes to see an inventory of what comes in the package. For the Parallel plugin for Claude, the marketplace listing supplies one under the heading "What's included." It names six skills. `migrate-to-parallel` moves integrations over from other web-data providers, and `parallel-api` is for building apps and agents on the Parallel API. `parallel-cli-setup` installs or upgrades the Parallel CLI, the command-line tool. `parallel-data-enrichment` adds web-sourced fields to lists in bulk, `parallel-decide` gives decisions grounded in current web evidence, and `parallel-deep-research` is reserved for explicit requests for deep research. The listing also shows `parallel-subagent`, which runs parallel-cli commands and returns output. With those seven names, the manager can match each item to a job that her team actually does.